**Does the upload at idle also pull new memories down?**

*My Python worker pushes files the moment the session goes idle. I take it that's a full sync, so the sandbox gets fresh memories too?*

It's only half of one. A regular sync on a self-hosted Claude Managed Agents (beta) worker runs both ways: memories that changed in the store are written to disk, and files the agent changed are uploaded. What an SDK worker (`EnvironmentWorker`) does when the session goes idle is narrower. It uploads changed files immediately, but it downloads nothing and deletes nothing. Regular syncs depend on calls to tools that run in the sandbox, so if no further tool calls happen, nothing else moves until the final sync, which runs when the session ends or reaches the worker's idle limit.